**Q: Two things I want in my watchOS app: measure a prompt's tokens up front, and send many prompts as one bulk job. Does Claude's Apple package do either?**

No on both counts. The features you mean are token counting and batch processing, and the Claude for Foundation Models Swift package (beta, for iOS 27, macOS 27, visionOS 27 and watchOS 27) offers neither. The package exposes only what Apple's Foundation Models provider protocol can represent, and that protocol has nothing for counting tokens or submitting batches. What you do get is the `LanguageModelSession` API, with calls such as `respond(to:)` and `streamResponse(to:)`. Because the package is not a general-purpose Messages API client, direct access to the Messages API in another language goes through Anthropic's Client SDKs.